When a user of Ravi's inventory app switches warehouses, he builds a fresh in-process tool server and passes it to `setMcpServers()` under the same name. The agent goes on answering from the old warehouse.

This is how the TypeScript Agent SDK treats in-process SDK servers, the MCP (Model Context Protocol) servers that run in-process rather than over stdio, HTTP or SSE. If one is already registered through `mcpServers` or an earlier call, naming it again keeps its running instance and its timeout. To run a new instance outside a cloud session, Ravi needs two calls: omit the server from one `setMcpServers()` call, then name it in the next.

Policies follow a separate rule. Passing a `tools` policy list for the server replaces its policies, and an empty list counts. Without a `tools` list, the existing policies stay as they are.